While browsing the claude.com marketplace, an operations manager at a furniture delivery firm comes across a name he does not recognise. Before forwarding it to his team, he wants a one-line answer to the question of what kind of product it is.

The product is Base44, and its marketplace listing supplies that line. It describes Base44 as "an AI-powered app builder that turns ideas into production-ready apps, faster." This is the listing's own characterisation, so the manager should attribute the words "production-ready" and "faster" to the listing when he passes them on. The same page explains what the description rests on: a user describes what they want to build, and Base44 generates a full-stack project. The listing also invites users to make Base44 "a native part of your AI workflow" by connecting it to Claude.